**Team plan owner here. Can I restrict Claude's code running for everyone, or is it each user's call?**

Owners on Team and Enterprise plans have full control over code execution and file creation. You can enable or disable the feature organization-wide, control its network access settings, and configure domain whitelisting so that access is allowed only to specific approved domains. These controls are in Organization settings > Capabilities. On Team plans the feature is on by default, with network access to package managers only. New Enterprise organizations also have it on by default, but with network access off. Connectors and artifacts can still send data when network access is disabled.